"Fabricated or misquoted citations in filed documents have resulted in sanctions," warns the triage memo in Anthropic's claude-for-legal litigation-legal plugin. The memo declares all of its rules, cases, statutes and regulations AI-generated and unverified, and calls for a verification pass in Westlaw, CourtListener, Trellis, Descrybe or the firm's own platform before anyone relies on them. That pass covers accuracy, good-law status and local variants, and matters especially for objections, motions to quash and correspondence with the issuing party. The subpoena-triage skill places this under Citation verification.